An open-source maintainer is wiring Claude Sonnet 5.5 into a bot that resolves issues by editing code and running commands. Some tickets are precise ("rename this flag everywhere"). Others are long investigations into flaky behavior. She wants sensible starting values for both.

Effort, the Claude Messages API setting for how many tokens the model spends, handles the split. For agentic coding and multistep tool use on Claude Sonnet 5.5, well-specified tasks start at `medium`, and harder or longer ones move to `high`.

Agentic coding also needs output room, because thinking counts toward `max_tokens`. Set it to 128,000, the model's maximum, and stream the response. The relevant request fields for a precise ticket are:

```json
{
  "model": "claude-sonnet-5-5",
  "max_tokens": 128000,
  "output_config": {"effort": "medium"}
}
```

For the flaky-behavior tickets, only the effort value changes, to `"high"`.